Two designs are on the table for a board-game studio's playtesting assistant on Claude Sonnet 5.6, whose balance simulations take minutes. One uses a message thread and the other doesn't. A developer asks whether leaving a simulation call unfinished between requests causes anything extra to be stored.

The mechanism is async tools on the Claude Messages API, where a `tool_result` block with `status: "running"` leaves a call open. The feature is eligible for zero data retention (ZDR), with restrictions that apply to Covered Models.

The two designs differ. Without a message thread, async tools add no storage of their own. Message threads aren't ZDR eligible, so in the threaded design the thread's own retention applies to the entire conversation, and that includes calls that are still running.